**Decision guide: where a disagreement in an MCP group gets settled**

When people in a Model Context Protocol (MCP) working group or interest group disagree, the first question is what kind of dispute it is.

**It is a technical or design disagreement within the group's scope.** Settle it inside the group before involving Core Maintainers. In an interest group, the Facilitator who leads it seeks rough consensus, and the result is non-binding. A working group makes binding decisions within scope by trying lazy consensus first, a formal vote second, and escalation to Core Maintainers last. An interest group that has adopted the WG Member tier, the level for sustained contributors, may follow those steps for internal decisions.

**It is about something other than the technical merits.** The following should go directly to Core Maintainers:

- scope disputes, meaning whether a topic falls within the charter
- authority disputes, meaning whether the group may decide a matter
- conflicts between groups
- Code of Conduct or behavioral concerns
- membership or participation disputes

**You are unsure at which level a working group takes a decision.** Read the Authority and Decision Rights table in its charter, which records the decisions taken at each level. The table is approved together with the charter and changes only through the process for amending a charter.

**The matter has been escalated by a Lead.** The Core Maintainer group picks one of its members to resolve the issue and report back, and that person should have no organizational affiliation in common with the parties. Three outcomes are possible: binding guidance, a request for more information, or a recommendation that all Core Maintainers deliberate. An initial response should arrive within 5 business days.